**Who can create an MCP tunnel?**

When a team needs a new MCP tunnel in the Claude Console, the role with the permission to create one is Admin. Seeing tunnels is far more widely available. A teammate assigned Billing, Developer, Limited Developer, Claude Code User, or User is able to view them, but creation is not listed among the permissions of those five roles.